**Worked example: a 10-second sync with audited deletes, in three SDKs**

Suppose several Claude Managed Agents (beta) sessions share a memory store of project notes, and their tools run in self-hosted sandboxes. The `EnvironmentWorker`, the SDK class that executes tools and syncs stores, has two memory options. The team wants notes to circulate faster than the 15 s default allows, and wants to see which files would be deleted before permitting any deletion.

Python takes seconds. The options go in the constructor, or in the `client.beta.environments.work.worker()` factory:

```python
EnvironmentWorker(client, environment_id=..., environment_key=..., workdir="/workspace",
                  memory_sync_interval=10, memory_sync_deletions="log_only")
```

TypeScript takes milliseconds in its options object:

```typescript
new EnvironmentWorker({ client, environmentId, environmentKey, workdir: "/workspace",
                        memorySyncIntervalMs: 10_000, memorySyncDeletions: "log_only" })
```

Go takes a duration and a constant, as fields of `environments.EnvironmentWorkerOptions`:

```go
MemorySyncInterval:  10 * time.Second,
MemorySyncDeletions: environments.MemorySyncDeletionsLogOnly,
```

Ten seconds is valid because the floor is 5 s. The team gets a narrower stale window and pays for it with more requests to the memory store.

With `"log_only"`, the worker performs every check that `"enabled"` performs and then writes a log line in place of the deletion. Once those lines show only intended removals, the team can switch to `"enabled"`. In Go, that means `environments.MemorySyncDeletionsEnabled`, which is the field's zero value, so dropping the `MemorySyncDeletions` line has the same effect. Go also has a disabled constant for workers that should never delete from the store.